**Pull request subscriptions in Claude Tag**

A subscription in Claude Tag follows a GitHub pull request and posts in the Slack thread when it updates. It works whether Claude opened the pull request or a person did. Claude reads the pull request's workflow runs and logs, so each post can say whether checks passed or failed. A subscription counts as standing work, which can be listed or cancelled later.